A drug safety officer learns that a participant was hospitalized with a reaction that the product's reference documents mention only in a milder form. She must decide whether regulators need to hear quickly. In Anthropic's clinical-trial-protocol skill (life-sciences repository), an adverse event is expected if it is listed in the Investigator's Brochure, device labeling or instructions for use (IFU), Protocol Section 3.3 or FDA-approved labeling. It is unexpected if it is not listed, or if it shows greater severity, greater frequency or a different body system than listed. Her case is unexpected because it is more severe than listed, and the hospitalization makes it serious. If it is also judged related to the intervention, it is a SUSAR (Suspected Unexpected Serious Adverse Reaction), which requires expedited FDA/IRB reporting.